A hobbyist's chess-coach program, written in Python, fakes a typewriter effect: it waits for Claude's full commentary, then prints it letter by letter with sleep calls. The player still sits through the whole wait before the first letter.

The Anthropic Python SDK can print Claude's text as it actually arrives. Opening the Messages API request with `client.messages.stream()` gives a stream object, and iterating over its `text_stream` yields the text in pieces:

```python
client = anthropic.Anthropic()

with client.messages.stream(
    max_tokens=1024,
    messages=[{"role": "user", "content": "Hello"}],
    model="claude-opus-5-6",
) as stream:
    for text in stream.text_stream:
        print(text, end="", flush=True)
```

The `end=""` argument keeps the pieces running together without added line breaks, and `flush=True` shows each piece immediately. The hobbyist swaps `"Hello"` for the position to discuss and deletes the sleep calls.